Take an authorization server whose new `issuer` on a Claude Enterprise MCP tunnel ends in `/realms/example`. Once the server has a tunnel route, its document to edit is `/.well-known/oauth-authorization-server/realms/example`. Without a path, the document would be `/.well-known/oauth-authorization-server`, or `/.well-known/openid-configuration` for a server that publishes only that one. The MCP server's `/.well-known/oauth-protected-resource` needs the identical `issuer`, path included:

```json
{
  "resource": "https://docs.abc123.tunnel.anthropic.com/mcp",
  "authorization_servers": ["https://auth.abc123.tunnel.anthropic.com/realms/example"]
}
```

The two edits together publish what is called split metadata.